Dives are interactive visualizations that the MotherDuck integration in the Claude marketplace can create. A Dive lets a user save an answer and share it with their team. According to the MotherDuck listing, Dives also stay up to date with the latest data in the user's MotherDuck data warehouse.